In the middle of routine work in Claude Code, one hard question can come up that deserves more thought than everything around it. Changing the effort level with `/effort`, which controls how long Claude thinks, is more than that moment requires. Leave the setting where it is and include the word `ultrathink` in the prompt that carries the tricky question, since that message is the only one that needs it.